**`verbose=True` on `ReActAgent.from_tools`**

`verbose=True` is set when the Claude Cookbook ReAct agent tutorial (March 2, 2024) creates its LlamaIndex agent in Python. That agent prints a trace for every query over its QueryEngine tools, which retrieve answers from indexed documents. A trace lists a Thought, an Action naming the tool, an Action Input and an Observation with the tool's response. It closes with a final Thought and an Answer. In the code, `llm` is Claude Opus 5.5 and `query_engine_tools` holds the Lyft and Uber 10-K tools.

```python
agent = ReActAgent.from_tools(
    query_engine_tools,
    llm=llm,
    verbose=True,
)
```